The firing of a backstop has one result for a hung MCP call: an error tool result for that call. This applies to Claude Managed Agents (beta) self-hosted workers that wrap an MCP server and whose MCP client has no timeout. The backstop is a fallback time limit, and which limit it is depends on the SDK. Before it fires, the hung call yields no error tool result, so the failure appears only once the limit is reached: 325 seconds in Python and Go, about a minute in TypeScript.